An enterprise architect at an insurance brokerage was asked to explain how Claude fits into the spreadsheets, slide decks, and documents her analysts build every day. She found two guides with nearly identical titles and assumed that one was a duplicate.

They are different versions. The architecture overview for Claude for Excel, PowerPoint, and Word is published once for Anthropic first party and once for third-party platforms. The titles are "Claude for Excel, PowerPoint, Word: Architecture Overview (Anthropic first party)" and "Claude for Excel, PowerPoint, Word: Architecture Overview (Third party platforms)." The words in parentheses tell her which to open: the first if the brokerage's setup is first party with Anthropic, the second if it runs through a third-party platform.

Both guides are listed in the references on Claude Academy's "Set up and govern Cowork" page.